Three Word documents make up the hiring packet that Anthropic illustrates for small businesses filling a role: one advertises the job, one guides the interviewers, and one makes the offer. To show what each should look like, Anthropic uses an invented Senior Product Manager opening as a sample case. That sample is the worked example in the reference folder of job-post-builder, a skill in the Small Business plugin, which lives in the anthropics/knowledge-work-plugins repository on GitHub.